**How do I tell an orphaned workspace volume from one that's still in use? I just reinstalled the self-hosted Claude Managed Agents sandbox chart on GKE.**

Match the volumes against the sandboxes. A workspace volume is named `workspace-<sandbox-name>`, so put these two lists side by side, using the environment's namespace:

```bash
kubectl -n cma get pvc
kubectl -n cma get sandboxes
```

A volume is a leftover when its sandbox isn't in the second list. These leftovers come from sandboxes that were deleted before the reinstall's owner-reference update (its third step), because such a sandbox leaves its volume behind. Delete only those volumes and keep every one whose sandbox is listed. There's no undo: deleting a volume permanently deletes its files.